**Four places where surplus input hides**

A slow-starting Claude API request may be carrying paragraphs its task never uses, guidance written for older models, images larger than the job requires, or a long conversation's old turns. The fixes are, in turn, deletion, a prompt audit, a resolution matched to the task and server-side context editing. Collectively they are called trimming. A cut is kept only if the eval supports it, because an extra call or extra tokens may appear elsewhere.